**Does Claude Code remember my corrections, and where does it keep them?**

*I thought CLAUDE.md was the only memory, meaning anything I don't write down myself is lost. True?*

No, there is also auto memory. These are notes that Claude writes for itself, based on your corrections and preferences. The two kinds differ in authorship: you write `CLAUDE.md`, while auto memory is its Claude-written counterpart.

Claude Code usually stores auto memory per git repository, under this directory:

```
~/.claude/projects/
```

The notes are shared across worktrees, so working in a different worktree of the same repository doesn't give you a separate set. Per-repository storage is the usual arrangement, which means it isn't guaranteed in every case.